Before recommending an add-on to the book club he runs, a retired engineer wants to know how much it can actually do and how its parts are arranged. For the Readwise plugin for Claude, the tool list answers him: there are 22 tools, and their prefixes split them into two groups. Six begin with readwise_ and deal with Readwise highlights and the daily review, for example readwise_search_highlights and readwise_get_daily_review. The other sixteen begin with reader_ and cover Reader documents, tags, highlights and exports, for example reader_search_documents, reader_list_tags, reader_create_highlight and reader_export_documents. A tool is a named operation the plugin exposes to Claude, so the prefix tells him which side of his library each one touches.